Hannah's nightly script prints what each group has been assigned, looping over a list in the response. One morning it stops with an error saying that it cannot loop over an empty value.

The list comes from the `roles` field of the Claude API's Get Compliance Group endpoint, `GET /v1/compliance/groups/{group_id}`. That field holds the role IDs assigned to the group, such as `rbac_role_01SGBg3kEnZrdsVR2QmyJbvD`. Its type is an array of strings or null, and her script only allowed for the array.

She adds a check in Python, where `group` is the parsed JSON response:

```python
roles = group["roles"]
if roles is None:
    print("roles is null")
else:
    for role_id in roles:
        print(role_id)
```

Each entry printed is a role ID string, and a null value no longer stops the run.